Priya runs a small logistics team and spends her first half hour each morning hopping between a chat app, a task tracker and a web page of delivery numbers. She wants one place in Claude that can look at all three for her.

Cowork fits this need. It is a workspace in Claude that reaches her tools in two ways. Connectors link it to tools such as Slack and Notion, and Claude in Chrome lets it read from browser tabs, which covers her web dashboard.

Priya adds her messaging, task and dashboard sources to Cowork. Once they are added, Cowork queries them in parallel, so the checking she used to do one app after another happens across all her sources together.